The desktop app at a small marina tells boat renters what conditions to expect. Its C# code has a hand-written `while` loop that sends a question to Claude, spots tool requests, calls the weather function, and resends everything. The maintainer wants to delete that plumbing.

The tool runner in the Claude C# SDK, currently in beta, replaces it. It runs tools when Claude calls them, handles the request/response cycle, and manages conversation state. `client.Beta.Messages.ToolRunner` takes the message parameters, a list of tools, and an optional `maxIterations` value that bounds the loop:

```csharp
var runner = client.Beta.Messages.ToolRunner(
    new MessageCreateParams
    {
        Model = Model.ClaudeOpus5_6,
        MaxTokens = 1024,
        Messages = [new BetaUserMessageParam { Content = "What's the weather in San Francisco?" }],
    },
    [getWeatherTool],
    maxIterations: 10
);

await foreach (var message in runner)
{
    // Read each response message here.
}
```

Here `getWeatherTool` is a tool defined with the SDK helpers. Each pass of `await foreach` yields one response message from `claude-opus-5-6`.